Red Team Access in Anthropic's Cyber Verification Program (CVP) has an applicant category for government red teams. The team provides its name, its lead, and its approximate headcount, along with confirmation that each test is authorized in advance by someone with authority over the systems. It also supplies one of three kinds of evidence: team members with offensive security certifications (such as OSCP, GPEN, or CREST Registered Tester), public evidence of its work such as research or conference talks, or a redacted internal test report. Approval isn't guaranteed by matching the category.